**`--permission-mode plan` and `cc-plugin-plan` in Claude Code**

The `--permission-mode plan` flag starts a single Claude Code session in plan mode, which lets you use plan mode instead of the plan sidebar that `/plan` can open in v2.1.346 or later:

```bash
claude --permission-mode plan
```

`cc-plugin-plan` is the built-in mod to disable when you want the sidebar off for every session. In a session that has the sidebar, run `/plugin`, search the **Built-in** tab for `cc-plugin-plan`, and disable it. After that, `/plan` and `Shift+Tab` enter plan mode again.